Jonas, a mobile developer, starts a build in the background, leaves a long Claude Code session open, and goes to a two-hour workshop. Coming back, he sees a suggestion to clear the conversation and a notice about the build. He wants to know why each appeared.

Both come from Claude Code 2.1.84. The first is the idle-return prompt, which nudges users returning after 75+ minutes to run `/clear`. Its purpose is to reduce unnecessary token re-caching on stale sessions, and Jonas's two hours away passed that mark.

The second concerns background bash tasks. When one appears stuck on an interactive prompt, Claude Code surfaces a notification after about 45 seconds. Jonas's build had stopped at a question waiting for input, which triggered the notice.